**Code review: handling a code execution response (Anthropic Python SDK, `claude-opus-5`)**

Submitted code:

```python
import anthropic

client = anthropic.Anthropic()

response = client.messages.create(
    model="claude-opus-5",
    max_tokens=1024,
    tools=[{"type": "code_execution_20260120", "name": "code_execution"}],
    messages=[
        {"role": "user", "content": "Calculate the mean and standard deviation of [1, 2, 3, 4, 5, 6, 7, 8, 9, 10]"}
    ],
)

# TODO: switch on stop_reason, run the Python, push the tool result back
for block in response.content:
    if block.type == "text":
        print(block.text)
```

**Comment 1, approved.** The declaration is right. Passing the type `code_execution_20260120` with the name `code_execution` in `tools` is how the code execution tool is enabled on Claude Platform.

**Comment 2, delete the TODO.** It describes an agent loop, and this call doesn't need one. Code execution is a server tool, meaning that Anthropic runs it. Claude invokes it without help from our code, and the output is already in `response`. We have no reason to branch on `stop_reason`, and we have no tool result to send back.

**Comment 3, print the other blocks.** The loop keeps only the final answer. The response from `claude-opus-5` also includes the Python that it wrote and the stdout of the sandbox that ran it. The call is in a `server_tool_use` block and the output is in a `bash_code_execution_tool_result` block. Suggested replacement:

```python
for block in response.content:
    if block.type == "server_tool_use":
        print(f"Tool call: {block.name} — {block.input}")
    elif block.type == "bash_code_execution_tool_result":
        print(f"stdout: {block.content.stdout}")
    elif block.type == "text":
        print(block.text)
```

Note the different paths: sandbox output is at `block.content.stdout`, while the written answer is at `block.text`.